For months, Owen has nodded along when colleagues say "you're ignoring the base rate." He is a product marketer who can calculate odds without trouble, yet he gets lost when someone explains why a 99% accurate test doesn't mean a 99% chance of being sick. Rereading generic explainers hasn't helped, because they cover what he already knows.

A conversation with Claude Opus 5.5 fits his problem. To begin, he describes two things: the concept he's stuck on and what he does understand. "I understand basic probability but I can't follow base rate arguments" is a sharper opening than "I don't understand statistics." Claude asks diagnostic questions, finds the point where his reasoning breaks, and builds the explanation from that gap. The diagnostic needs no files; a CSV or XLSX export is only for a workbook built on his own numbers.